# Decision guide: which Law Student Plugin skill fits what you have?

The Law Student Plugin in Anthropic's claude-for-legal repository leans on materials the student supplies, so the choice of skill often follows from what is in hand and which exam is ahead.

**Do you have fewer than ten items to share?** The plugin's cold-start interview, which is its first run, targets ten to twenty. It asks for syllabi, papers, past outlines, graded essays, MBE sets (Multistate Bar Examination questions) and old exams, with particular interest in exams by the same professor. Falling short of the target marks the practice profile `LIMITED DATA`. Downstream skills are thinner in that state until more material is added.

**Do you have a professor's earlier exams and a final approaching?** Use `/law-student:exam-forecast [class]`. It studies past exams from that same professor and produces a forecast of the upcoming exam.

**Do you have class notes and a casebook but no finished outline?** Use `/law-student:outline-builder [subject]`. It builds a new outline or extends an existing one in your format. You get a scaffold made of a topic tree, slots for sub-topics and placeholders for cases. You fill in the rules from your notes and casebook while the skill asks Socratic questions.

**Do you have only a syllabus?** Outline-builder will not turn that alone into a populated outline.

**Is the exam ahead the bar?** Use `/law-student:bar-prep-questions [subject]`, which writes MBE or essay questions. It takes jurisdiction into account, whether UBE (Uniform Bar Examination), NextGen or state-specific. It also flags the majority/UBE rule versus the rule in your state.